Aiko has exactly one obsolete identity provider to retire from her startup's Anthropic organization and doesn't want to write a program for it. A single terminal command is enough.

The Claude API's Archive Federation Issuer endpoint archives a federation issuer, which is a registered external OIDC identity provider. With curl she sends an empty POST:

```bash
curl https://api.anthropic.com/v1/organizations/federation_issuers/$FEDERATION_ISSUER_ID/archive \
    -X POST \
    -H 'Content-Length: 0' \
    -H 'anthropic-version: 2026-10-21' \
    -H "Authorization: Bearer $ANTHROPIC_API_KEY"
```

`$FEDERATION_ISSUER_ID` holds the issuer's ID. Despite its name, `$ANTHROPIC_API_KEY` must contain an OAuth access token with the `org:admin` scope, which comes from `ant auth login --scope org:admin` or a workload identity federation rule. Admin API keys are not accepted. The request is rejected with 400 if a live (non-archived) federation rule still references the issuer.